**User profile IDs across organizations**

A user profile ID, the `uprof_` value naming an end customer, is checked against the organization that sends the request. Outside Microsoft Foundry, the check fails with a `400` `invalid_request_error` when the request and the user profile come from different organizations. Owning both doesn't change the result: an organization on the Claude API and one on Claude Platform on AWS are still different organizations. Your Anthropic account team can have one organization share its user profiles with the other.